Helm's release history Secrets keep a record of the key used to install a research preview MCP tunnel, so that credential stays recoverable from the cluster for as long as it remains unrevoked. The credential is the Tunnels API key in Claude Enterprise. Ask an Owner or Primary Owner to revoke it ahead of the migration and each time such a key is used afterward. The control is **Manage keys**, found under **Tunnels API** in **Organization settings > Tunnels**.